# Questions and answers: what break-trace reads, returns and leaves alone

The break-trace skill is part of the GL Reconciler plugin in Anthropic's anthropics/financial-services repository. It traces a reconciliation break, a difference between the general ledger (GL) and a subledger, to its source.

**Where does the GL evidence come from?**
Claude is told to use the internal-gl MCP (Model Context Protocol connector) to retrieve the journal entry or posting behind the GL line. That means its entry id, posting date, source system, batch id and preparer.

**And the subledger evidence?**
A different connector, the subledger MCP, supplies the matching transaction, with the trade id, the trade and settle dates, the counterparty, the source feed and the FX rate used.

**What comes back for each traced break?**
The result is a JSON object of five fields, following this template:

```json
{
  "key": "...",
  "root_cause": "one sentence as above",
  "owner": "ops | reference-data | accounting | upstream-system",
  "expected_clear_date": "YYYY-MM-DD or null",
  "action": "monitor | adjust | raise-ticket | suppress"
}
```

In the template, "one sentence as above" refers to a root-cause sentence that names the side, what it did and the reason.

**How many values can `owner` and `action` take?**
Each has four options, of which one is chosen. Ownership goes to ops, reference-data, accounting or upstream-system. The action is monitor, adjust, raise-ticket or suppress.

**If the action is adjust, does break-trace make the adjustment?**
No. The skill diagnoses and does not post, and it states that only the resolver writes adjustments. A value of adjust records the action for that break without writing anything to the ledger.